**Q: I know grep's flags from the shell. Does the `Grep` tool in the Python Agent SDK take them as one flags string?**

No, each flag is its own optional key in the input dict. `-i` makes the search case-insensitive, `-n` shows line numbers, and `-o` prints only the matched parts of each line; those three are bools. The context options are integers: `-B` sets the lines shown before each match, `-A` the lines after, and `context` the lines both before and after. `-C` is an alias of `context`.

```python
{
    "pattern": "timeout",
    "output_mode": "content",
    "-i": True,
    "-n": True,
    "-C": 2,
}
```